Five default options are available at the end of a case status summary in Anthropic's legal-clinic plugin for law school clinics: draft the X, escalate, get more facts, watch and wait, or something else. They are not fixed, since the plugin's `status` skill treats them as a place to begin and expects them to be adapted to its output. Together they form the default branches of the next-steps decision tree used by that skill in the claude-for-legal GitHub repository.